**Q: I ran our Claude organization export on Friday, went away for the weekend, and on Monday the link was dead. I thought these stayed valid for a week or so?**

The window is much shorter. A download link for a Claude organization data export expires 24 hours after it's created, so a Friday link is gone by Monday. It may also work only once, which is why you should download the file right away.

To get a fresh link, repeat the export as the Primary Owner of your Team or Enterprise plan: open Organization settings > Data and privacy on the web app or Claude Desktop and click "Export Data" again. The same fix applies when a link simply won't open.